**My SandboxTemplate has `volumeClaimTemplates`, but `cma-dispatcher` in direct mode ignores them. Where does `/workspace` storage come from?**

That is expected. On the direct path (`-claim-mode direct`, where the dispatcher creates each CMA session's Sandbox itself), `cma-dispatcher` copies no `volumeClaimTemplates` from the SandboxTemplate, at `v1alpha1` or `v1beta1`. The reason is that the GKE add-on's `v1alpha1` SandboxTemplate schema stores none.

The Sandbox schema does store them, so the dispatcher writes its own `workspace` claim onto each Sandbox. `-workspace-claim-size` sets the size, 10 GiB by default, and `-workspace-storage-class` sets the StorageClass, with the cluster default used otherwise. One exception: a template that defines its own `workspace` volume keeps it.